Rolling out an Anthropic-published plugin to several Claude Tag Bundles, which give Claude tools in Slack, starts with one manual step. Choose a Bundle that should run it, read its plugins through the Claude Tag API (beta, Claude Enterprise only), add the plugin in claude.ai, and read again. The ID that newly appears can be reused with the remaining Bundles. This route is needed because plugins from Anthropic are absent from what the Plugins API lists.